**Judging a new AI model on your own tasks**

Public scores for a newly released model reveal little about how it handles a particular scientist's work, and such releases are frequent. A repeatable test made from the tasks that scientist cares about can answer the question within minutes. Building this personal benchmark, and deciding in advance what to do when AI improves at those tasks, is taught in the Claude Academy course "AI Fluency for Scientists (beta)".